**Q: I use Claude Code with my personal Max plan, and my company has Claude for Work plus an Anthropic API account. Does the Settings > Account > "Delete Account" procedure cover all of these?**

It covers your personal account only. That procedure is for Anthropic's consumer products, such as Claude Free, Pro and Max, and it includes accounts on those plans that use Claude Code. Commercial products, such as Claude for Work and the Anthropic API, have separate guidance from Anthropic, so follow that for your company's accounts. For the Max account, remember to cancel the subscription in Billing settings and wait for the current subscription period to end before deleting. Deletion is permanent.